Multi-tab persistence is the topic of an example file in the cobrowse-sdk skill of the Zoom plugin, a partner-built Claude plugin in Anthropic's knowledge-work-plugins GitHub repository. The example states that Zoom Cobrowse sessions can continue across browser tabs. It attaches two conditions to that behavior: the sessions must be configured correctly, and browser constraints must be met. The file sits at `partner-built/zoom-plugin/skills/cobrowse-sdk/examples/multi-tab-persistence.md`.